**`X-Api-Key` through `ANTHROPIC_CUSTOM_HEADERS`**

`X-Api-Key` is not the header that the `ant` CLI uses for a Claude API key; `ant` puts the key in `Authorization`. When a proxy or gateway needs `X-Api-Key`, add that header as a line of `ANTHROPIC_CUSTOM_HEADERS`, the custom-header variable of the latest `ant` version. Unset `ANTHROPIC_API_KEY` and `ANTHROPIC_AUTH_TOKEN` as well, which stops `Authorization` from going out alongside it.

```bash
unset ANTHROPIC_API_KEY ANTHROPIC_AUTH_TOKEN
ANTHROPIC_CUSTOM_HEADERS="X-Api-Key: <key>" ant models list
```

A command run with `--profile` ignores the line unless you pipe a key or token to it. On Claude Models on Google Cloud (Anthropic managed), the whole variable is ignored.